An intern has an empty spreadsheet and a list of peer companies, and she must decide which columns to fill before anyone can compare valuations. For a trading comps analysis, which values a company against similar public ones, the initiating-coverage skill's valuation reference (equity-research plugin, Anthropic's anthropics/financial-services repository) lists the required data. Each company needs its current stock price and shares outstanding, its latest fiscal year financial statements, next-year consensus estimates (NTM, next twelve months) and historical growth rates. From these she calculates three market metrics:

```
Market Cap = Share Price × Shares Outstanding
Enterprise Value = Market Cap + Debt + Minority Interest + Preferred - Cash
Net Debt = Total Debt - Cash & Equivalents
```

Enterprise value starts from market cap, adds debt, minority interest and preferred, and subtracts cash.